Trend reports, location reports and keyword reports can each be listed or retrieved by Claude through paired plugin tools. For trends, the pair is `listLocalFalconTrendReports` and `getLocalFalconTrendReport`. Locations are handled by `listLocalFalconLocationReports` and `getLocalFalconLocationReport`, while keywords use `listLocalFalconKeywordReports` and `getLocalFalconKeywordReport`. As the names indicate, these pairs come from Local Falcon, whose Claude marketplace listing includes all six.